Besides its main cluster, a geological survey company keeps a few agent workers on machines in a field office, installed separately from the rest of its self-hosted Claude Managed Agents deployment. The upgrade checklist covers the cluster, and the engineer wonders what to do about those extra machines.

Workers that run outside the sandbox chart on Kubernetes, or outside the stack on Docker Compose, get their own step. After clients stop sending messages and no session is running, stop each of those workers' sessions gracefully. Send the stop requests to your self-hosted server, not to `api.anthropic.com`. Then wait until no work item is `stopping`. Only after that do you move on to the sandboxes: the dispatcher and sandbox pods on Kubernetes, or the idle wait and `docker compose stop sandbox` on Docker Compose.